Late on a Friday, a junior developer at an events agency is setting up a Zoom meeting program on Linux. She has installed the dependencies, but her terminal now shows errors about a library that she never added herself.

If those errors concern SDL2, the partner-built Zoom plugin in anthropics/knowledge-work-plugins has a fix in its Linux reference for the Zoom Meeting SDK. Under the comment "If SDL2 errors occur", it installs three packages on Ubuntu 22/23:

```bash
apt-get install -y libegl-mesa0 libsdl2-dev g++-multilib
```

On CentOS 8/9, one package covers it:

```bash
sudo yum install -y SDL2-devel
```

The step is conditional. The reference offers these packages as a response to SDL2 errors, so she runs the command for her system once she confirms that the messages mention SDL2.